**Q: Context filling up in Claude Code. Any built-in way to see what's eating it and what to do?**

Run the `/context` command. Claude Code 2.1.74 added actionable suggestions to it, so the command points out problems and offers specific optimization tips. The suggestions cover three things: context-heavy tools, memory bloat and capacity warnings. If you suspect that a tool or your memory content is taking up too much room, `/context` is built to identify both, and it pairs what it finds with tips for optimizing.